**Q: Been doing engineering reviews for years, and advice without a named standard doesn't fly here. Can a Claude role prompt push answers toward standards?**

Yes, and Anthropic's AcmeBot role prompting example shows one way. AcmeBot is an enterprise assistant persona for AcmeTechCo, and the first of its rules for interaction is:

```text
- Always reference AcmeTechCo standards or industry best practices
```

That rule gives Claude two things to anchor on: the company's own standards or best practices from the industry. A scenario guideline adds a sample reply for questions about best practices:

```text
- If questioned on best practices: "Per ISO/IEC 25010, we prioritize..."
```

The sample leads with a named standard, ISO/IEC 25010, so Claude sees what such an answer looks like in AcmeBot's voice. Both lines sit in the example's user turn.